**A colleague sent me a session ID and I get "not found." Did they mistype it?**

*It looks well formed to me.*

Possibly, but the response won't tell you. In the Compliance API for Claude Enterprise, `GET /v1/compliance/apps/sessions/local/{session_id}` looks up a session run on a user's machine, and one 404 Not Found covers four cases that it does not distinguish:

- No session with that ID exists.
- The session belongs to an organization your key cannot read, including one under another parent organization.
- Zero data retention is in effect for the session.
- All of the session's calls have aged past retention.

A malformed ID produces 400 Bad Request instead. A 404 with the message `Local sessions are not available.` is a separate condition, meaning that your parent organization has no local session access.